Before every run of her lesson-drafting agent, Hana's script writes a temporary configuration file to disk, and it restarts the whole session whenever a teacher wants one value changed. The TypeScript Agent SDK offers a simpler route through the `settings` option.

That option accepts three forms: an inline settings object, a path to a settings file, or an inline JSON string. Whichever form she uses, the values populate the flag-settings layer in Claude Code's settings precedence order. To change them while the session is running, she uses `applyFlagSettings()`.

```typescript
// Inline object
query({ prompt, options: { settings: { outputStyle: chosenStyle } } });

// File path
query({ prompt, options: { settings: "./agent-settings.json" } });
```

The first call also shows where `outputStyle` belongs: it is not an `Options` field, so it goes in `settings` or a settings file.